**Which marketplace validation failures are worth retrying?**

Look at `manifest_error_code` in the report from Validate Plugin Marketplace Archive (Plugins API, Claude Enterprise organizations only). For these seven codes, try the same request again later:

- `marketplace_host_rate_limited`
- `marketplace_host_server_error`
- `marketplace_host_timeout`
- `marketplace_host_unreachable`
- `marketplace_repo_access_denied`
- `marketplace_validate_deadline_exceeded`
- `marketplace_validate_network_error`

Any other code usually means something to fix, and `manifest_error` describes it. More codes may be added, so let your handler cope with values it doesn't recognize. Note that `marketplace_validate_deadline_exceeded` can recur when plugin sources outside the marketplace are too many or too large. Retries count toward the limit of 10 validation requests per minute per organization.